**Why traffic must be separated everywhere before a single acceptance**

Zero data retention (ZDR) can turn on in an organization where nobody accepted anything. If your company offers ZDR to customers from three Claude Platform organizations and has separated eligible traffic in only one, accepting there can enable ZDR in the other two when they are linked. Separate the traffic in all three first. Unlinked organizations need one acceptance apiece. The agreement in question is the **Platform Zero Data Retention terms**.